A hospital network's desktop administrator moved her Claude Desktop fleet to the Enterprise Admin Console, the web console that delivers Claude Desktop configuration for an organization. Her laptops reach the internet only through a corporate proxy, and she wants to delete the old macOS configuration profile entirely now that the console holds her settings.

She can't remove all of it. The Enterprise Admin Console can't set Claude Desktop's network proxy keys, so those keys have to remain in a managed profile: a macOS configuration profile, a Windows registry policy, or `/etc/claude-desktop/managed-settings.json` on Linux. One side effect needs attention. When the proxy keys are the only keys in the profile, the device ignores the console's `relaunchEnforcementHours` and uses the default of 24 hours.